Opting one request into the preserved-thinking check on the Claude Messages API takes a beta header and a field. The check compares every replayed `thinking` block with the system prompt, tools and messages that preceded it. The header is `anthropic-beta: thinking-binding-controls-2026-08-01`, and by itself it does not switch enforcement on. Enforcement, along with a report in the response, comes from explicitly setting `prefix_mismatch_behavior` inside `thinking.block_binding` to `"drop_block"` or `"error"`:

```json
"thinking": {"type": "adaptive", "block_binding": {"prefix_mismatch_behavior": "drop_block"}}
```